# Deel and Legal Soft compared: two micro1 customers

micro1 offers an AI interviewer built on Claude. Anthropic's micro1 case study reports on two of micro1's customers, Deel and Legal Soft, and each story connects to a different weakness of traditional technical recruiting. The case study lists three such weaknesses: resumes alone cannot determine who is eligible for an interview, manual screening calls use up countless recruiter hours, and take-home tests reveal little because up to 85% of candidates use AI to complete them.

| | Deel | Legal Soft |
|---|---|---|
| Starting point | 85% of candidates used AI for take-home tests | 33 people were on the interviewing team |
| Main change | Human interview pass rates rose from 10% to 50% | The team went from 33 to 12, with 64% less staff time |
| Cost effect | Recruitment costs fell by over 80% | Over $400,000 saved annually in recruitment costs |
| Other result | Candidate quality improved | 10,000 monthly screenings maintained, and EBITDA margins improved by 30% |

EBITDA stands for earnings before interest, taxes, depreciation and amortization.

Deel's figures concern how many candidates passed their human interviews, while Legal Soft's concern how many staff a fixed screening volume required. The case study says micro1's platform lets recruiters concentrate on high-value decisions rather than routine screenings. micro1's stated aim is to make every recruiter on the planet 100x more powerful through AI-powered interviewing, and its CRO, William Almeida, described the goal as empowering recruiters: "We want to 10x their efficiency."